A computer science teacher, Mrs. Haddad, wants her students' gradebook tool to show an interactive score breakdown in the chat. She knows tools and resources from the Model Context Protocol (MCP) and assumes an embedded interface will need some entirely new building block.

With MCP Apps, the core pattern is a pairing of two MCP primitives she already knows. The first is a tool that declares a UI resource in its description. The second is that UI resource, which renders data as an interactive HTML interface. The link between them looks like this in the tool description, with an example address:

```json
{
  "_meta": {
    "ui": {
      "resourceUri": "ui://gradebook/breakdown"
    }
  }
}
```

Her server therefore provides both halves: the gradebook tool, and the HTML page behind that `ui://` address, which a host such as Claude Desktop renders in the conversation.